# How to Run One Java Request Flow on Claude Platform on AWS or Microsoft Foundry

With the Anthropic Java SDK, the platform is selected when the client is built, by passing a platform-specific `Backend` to `.backend()`. Each backend's artifact is installed together with `anthropic-java` at the same version.

**Step 1: build the client.** Claude Platform on AWS uses `AwsBackend` from `com.anthropic:anthropic-java-aws`, and this support is in beta. Calling `AwsBackend.fromEnv()` reads `ANTHROPIC_AWS_WORKSPACE_ID` and draws on the AWS default region/credential chain. `AwsBackend.builder()` is the other way to create it.

```java
AnthropicClient client = AnthropicOkHttpClient.builder()
    .backend(AwsBackend.fromEnv())
    .build();
```

Microsoft Foundry uses `FoundryBackend` from `com.anthropic:anthropic-java-foundry`, created by either `FoundryBackend.fromEnv()` or `FoundryBackend.builder()`.

```java
AnthropicClient client = AnthropicOkHttpClient.builder()
    .backend(FoundryBackend.fromEnv())
    .build();
```

**Step 2: send a request and keep the HTTP details.** Placing `withRawResponse()` ahead of an HTTP method call exposes the status code, the headers, and the raw response body. The helper below takes the client and a prepared `MessageCreateParams`. The types `HttpResponseFor` and `Headers` come from the `com.anthropic.core.http` package.

```java
Message send(AnthropicClient client, MessageCreateParams params) {
    HttpResponseFor<Message> message = client.messages().withRawResponse().create(params);
    int statusCode = message.statusCode();
    Headers headers = message.headers();
    System.out.println(statusCode);
    System.out.println(headers);
    return message.parse();
}
```

**Step 3: return the typed message.** The helper's last line calls `parse()`, which deserializes the raw response into a `Message` instance. Callers receive the Java object even though the request went through the raw-response path.